A university lecturer teaching secure systems wants a real example of several safeguards all failing quietly, so students can see why reviewing one program at a time falls short.

Anthropic's article of October 6, 2026 describes such a flaw from Booz Allen's work. Code that runs at power-on used a stored security key to decide whether a device should lock itself or erase its data. Each opportunity to lock that key was missed:

- When the key was first saved, the setting that would have protected it was switched off.
- The code that wrote the key to the hardware passed that setting along without correcting it.
- A separate safeguard that could have locked the key afterward was never turned on.

A Claude Mythos-class model found the vulnerability by following that one setting through two different programs written in two different languages, then confirming that nothing ever locked the key.